Sometimes an answer written in a Slack thread holds information the whole channel needs to see. For that case, and only that case, the reply can also be posted to the channel. The option that does so is `reply_broadcast`, and the restriction on it is stated in the `slack-messaging` skill of the partner-built Slack plugin in anthropics/knowledge-work-plugins, which otherwise recommends threads for keeping the main channel clean.